**`/plugin install <git address>` in Claude Code**

`/plugin install <git address>` installs a repository's plugin at user scope when you type it in an interactive Claude Code terminal session. It requires Claude Code v2.1.337 or later, and `i` works as an alias for `install`.

```text
/plugin install <git address>
```

If the repository holds several plugins, Claude Code lists their names instead of installing. A path isn't accepted here: passing one shows `Marketplace "<name>" not found`.